**Editorial review: a draft recap of Anthropic's April 15, 2024 Consumer Terms of Service update**

A writer submitted four sentences about the revision of Anthropic's Consumer Terms of Service that took effect on April 15, 2024. Each one needs a correction.

**Draft:** "Claude wrote Anthropic's new terms."
**Comment:** This overstates Claude's role. Anthropic did the reorganizing and simplifying of its Terms of Service, with some help from Claude, and the purpose was to make the terms easier to understand.

**Draft:** "The word 'Providers' was redefined to mean Anthropic's service providers."
**Comment:** Three groups are missing. The updated definition of "Providers" took in affiliates, licensors, and distributors as well as service providers. List all four.

**Draft:** "Anthropic promised to update its software automatically."
**Comment:** No promise was announced. Anthropic clarified its terms on software updates, and one point was that it *may* offer automatic updates so that users have access to the latest version. Keep the word "may" and keep the purpose.

**Draft:** "Anthropic gave no reason for looking at its terms again."
**Comment:** It did give one. In the Claude Help Center article announcing the changes, Anthropic stated that it reviews its policies and terms in order to provide its users with the highest level of protection and clarity.

The revised recap should also carry the effective date, April 15, 2024, and name the document as the Consumer Terms of Service.